When a 400 `invalid_request_error` from the Claude Messages API includes `Input should be 'running', 'completed' or 'failed'`, a `tool_result` block has an unsupported value in its `status` field, which belongs to async tools. The message lists everything that the field allows. Change the block's `status` to `"running"`, `"completed"` or `"failed"` and send the request again.